At a greeting-card generator, the developer who will add the team's encryption key would like to choose it from a list, and a teammate only wants to look at which keys exist. The cloud admin needs to turn those wishes into permissions.

On Claude Platform on AWS, each task around a customer-managed encryption key (CMEK) maps to IAM actions on the principal that signs in:

| Task | IAM actions |
| --- | --- |
| Add a key | `aws-external-anthropic:RegisterKey` |
| View keys | `aws-external-anthropic:ListKeys` and `aws-external-anthropic:GetKey` |
| Pick the key from a list (optional) | `kms:ListKeys` and `kms:DescribeKey` |

The prefixes deserve attention: `aws-external-anthropic:ListKeys` is for viewing keys, while `kms:ListKeys` serves the optional picker. Signing in needs `aws-external-anthropic:AssumeConsole`. Attaching a key to a workspace is a separate task with its own permissions.